**Letting Claude Code repeat an interrupted MCP call**

A connection to a Model Context Protocol (MCP) server can close while a tool call is still waiting for its answer. If the server is an HTTP server or a claude.ai connector, Claude Code can send the call again, a single time, over a new connection. Server authors should mark the tools that are safe to call twice, through `annotations` in the `tools/list` entry, so that this repeat can happen. When a pending call is not repeated, it can fail with `connection closed before the tool call was answered`.